**`package.json` during a Claude Agent SDK migration**

`package.json` gets its own check when a TypeScript or JavaScript project moves from the Claude Code SDK to the Claude Agent SDK. If `@anthropic-ai/claude-code` is still listed in the file, replace it with `@anthropic-ai/claude-agent-sdk`. Change the version range in the same edit, for example from `"^0.0.42"` to `"^0.3.0"`.

```text
Before: "@anthropic-ai/claude-code": "^0.0.42"
After:  "@anthropic-ai/claude-agent-sdk": "^0.3.0"
```